**We run lots of bots that join Zoom meetings limited to authenticated users. Do we really have to collect a ZAK token from someone attending each meeting? That sounds painful.**

You don't. The bot authentication reference in the Zoom plugin, part of Anthropic's knowledge-work-plugins repository, names this belief as a common mistake. A ZAK token (Zoom Access Key) proves that a bot is authenticated as a Zoom user, and any Zoom account's ZAK satisfies the "Only Authenticated Users" requirement, whether or not that account belongs to a meeting participant. The reference advises creating one service account, such as `meeting-bot@company.com`, for all your bots. This works because there is no concurrency limit: a single service account can generate unlimited ZAK tokens.